**Paddle MCP server: integration work**

The Paddle MCP (Model Context Protocol) server covers integration tasks in addition to pricing and billing. According to the Paddle listing on the Claude marketplace, an agent connected to it can do three things in this area: generate integration code, configure webhooks, and simulate events for testing. The server is remote and hosted, and agents connect to it over HTTPS.